**Q: I assumed Claude Cowork was fire-and-forget: type a request, walk away, and have no say until it finishes. Is that right?**

No, you stay involved. Claude Cowork turns a conversation with Claude into a working session with three roles in play. You describe the task, Claude plans it and executes it, and you steer along the way. Steering means that you can redirect the work mid-task rather than waiting for the end. Suppose you ask Claude to turn a folder of notes into a summary document and notice partway through that it is emphasizing the wrong topic. You can say so during the session. Claude does the planning and execution, and the direction remains yours.